A data engineer's Managed Agents session took far longer than usual to answer one message, and she wants a breakdown of where the time went.

She can expand the `anthropic.session.turn` OpenTelemetry span that the Claude API emits for that turn, which is the agent's work on a session thread for one trigger. Its children are:

* `anthropic.model_request` spans.
* An `anthropic.compaction` span for each compaction that completes in the turn.
* A tool span, such as `anthropic.tool_use bash`, each time the API runs a tool in the turn, with some exceptions.
* MCP client spans, except those for tool calls.
* An `anthropic.session.turn` span for each turn on another thread that this turn or its reply starts.
* An `anthropic.session.outcome_evaluation` span for each iteration of an outcome evaluation that this turn starts.

Because of the exceptions, a count of tool spans can be lower than the number of tool runs.